**We want to create a Patient only when nobody with that identifier exists yet. If I send If-None-Exist and there's already a match, I get the existing resource back with a 200 rather than an error, right?**

Yes, that matches the fhir-developer skill in Anthropic's Claude for Healthcare plugin. The skill calls this conditional create. The client sends the If-None-Exist header with a search criterion, such as an identifier:

```
If-None-Exist: identifier=http://mrn|12345
```

The skill describes two outcomes. When a match exists, the server returns the existing resource with status 200. When nothing matches, the server creates a new resource and returns 201. A client can therefore read the status code to learn which happened: 200 for an existing resource, 201 for a new one.